**The Pinterest Ads Optimizer - Automations.app plugin looks at product feeds and Shopping ads too, right?**

It does, through the pinterest-ads-catalog-shopping skill. The plugin's listing in the Claude marketplace says this skill reviews three things: Pinterest Catalogs, product groups and Shopping ads. The purpose of the review is to find "practical feed or merchandising fixes," so it addresses both the product feed and how products are merchandised. Shopping is one of the areas the plugin covers, alongside campaign audits, creative, keywords, Performance+, attribution, budget pacing and testing. The plugin's 12 skills, this one included, are listed as read-only.